`tunnel-gateway` and `tunnel-client` are the two images of a Claude Enterprise MCP tunnel stack. If you built either one for a forward proxy, set its `repository` and `digest` in the Helm `values.yaml`, inside the existing `gateway` and `tunnel` keys. Name a pull Secret under `imagePullSecrets` and create it ahead of deployment. Check the rendered chart for your digests.

```yaml
gateway:
  image:
    repository: <your tunnel-gateway repository>
    digest: <your tunnel-gateway digest>
tunnel:
  client:
    image:
      repository: <your tunnel-client repository>
      digest: <your tunnel-client digest>
```